**Honestly, I don't quite know what I want out of this project yet. Is it too early to hand it to Claude Cowork?**

Probably, yes. A goal that you are still working out suits Claude Chat, where a few turns of back-and-forth let you steer as you think. Claude Cowork, the mode for delegating a job to Claude, suits the point at which you have a clear deliverable in mind and the work is multi-step, multi-source or long-running. Ask yourself two questions: can you name the deliverable, and does the work take more than a few exchanges? An unsettled goal and a short exchange point to Chat, while a defined deliverable with many steps, many sources or a long run points to Cowork.